**What if the pod name sits in the middle of my Idira SWA SPIFFE ID? A trailing wildcard on the Claude API federation rule doesn't seem to fit.**

Use two parts of the Workload Identity Federation rule together. In `subject_prefix`, place the `*` at the position where the pod or container name appears in the ID issued by Idira Secure Workload Access (SWA). Then add a `condition` to the rule that checks the remainder of the ID. The `condition` matters because a `subject_prefix` that ends in `*` gives access to all workloads whose SPIFFE IDs start with that prefix.